The `{ "source": "skills-dir" }` entry in a Claude Code `strictKnownMarketplaces` allowlist keeps skills-directory plugins loading under that allowlist. Skills-directory plugins are the ones users keep under `~/.claude/skills/` or a project's `.claude/skills/` in folders that contain a `.claude-plugin/plugin.json`. Remove the entry from the allowlist and those plugins stop loading. The entry matches no marketplace. It also can't save these plugins when a customization type is locked with `strictPluginOnlyCustomization`, because that lock stops them either way.